Skip ahead to Phase 3, regenerate Phase 2, or exit: those are the three choices a user gets when rerunning a step that seems to be finished in the clinical-trial-protocol skill from Anthropic's anthropics/healthcare GitHub repository. The second choice replaces the existing content. What triggers the prompt, and its warning that "Phase 2 appears to be already completed", is finding `waypoints/02_protocol_foundation.md` already in place at Step 2, Protocol Foundation.